To create and add the elements of a Ninout form, Claude has a set of tools named for the item each one handles. Surveys, questions, answer items, and sub items correspond to `create_survey`, `create_question`, `add_answer_item`, and `create_sub_item`. Logic, collectors, and complete actions correspond to `create_logic`, `create_collector`, and `create_complete_action`. The remaining names are `create_variable`, `create_questionnaire_variable`, `create_lookup`, `create_ai_lookup`, and `create_service_integration`. All of them are tools of the Ninout connector in the Claude marketplace.